**Troubleshooting a Managed Agents client that uses async tools**

These entries apply to Claude Managed Agents sessions (beta, header `managed-agents-2026-04-01`) with async tools enabled, where the agent makes tool calls from short scripts it writes and keeps working while they run.

**Sending a custom tool's result returns a 400 error.**
Check whether the call needed confirmation. For such a call, `user.tool_confirmation` has to be sent before `user.custom_tool_result`. Other answers may go out in any order, including while the session is `running`.

**Sending a result fails with a network error, a 429, or a 5xx status.**
Send it again. The call goes on waiting until it has a result, and a second result does nothing to the call, so the retry is safe.

**The event stream ended, and no error appeared.**
Streams can drop, and the server can also end one without an error after several minutes with no event. Reconnect to the session. To make recovery possible, write each call's ID before starting the call, and its result before sending it, to storage that outlives the client.

**The agent has stopped, yet the session still shows `running`.**
A model refusal or an error can stop the agent while its scripts remain open. Those open scripts can hold the session in `running`.

**A result was sent but had no effect after an interrupt.**
The server can close a call while your code is running it, and an interrupt is one such occasion. It then ignores your result. Your code is not stopped by the closure, and a self-hosted worker can still run the call too. Watch the stream for the server's error result.